Kwame writes a desktop client for the Model Context Protocol (MCP). A server has begun sending forms with answers suggested in advance, and he worries that a server naming a value obliges his application to send that value straight back.

It doesn't. The suggestion is a `default` in an elicitation request, the mechanism tools use to ask for information on demand. According to SEP-1034 (created 2025-07-22, status Final), clients retain full control over what data is sent to servers, even when defaults are present. A server might send this property:

```typescript
cc: { type: "string", title: "CC", default: "john@company.com" }
```

If Kwame's client supports defaults, it SHOULD pre-populate the CC field with that address, where the user can see and modify it before submission. Without support, it MAY ignore the field entirely. SEP-1034 is a historical record, and the current MCP specification is authoritative.